A contracts manager at a software company looks over five trial rows and sees trouble in three columns. One is mostly undecided, one has answers that match none of the listed choices, and one has reworded language that should have been copied.

The sample run of the tabular-review skill (corporate-legal plugin, Anthropic's claude-for-legal repository) names each symptom and its fix. Where most answers are `unclear`, meaning something is there but can't be confidently classified, the column's prompt is ambiguous and should be rewritten. Where a `classify` column's answers don't fit its fixed options, the fix is to add options or change the type to `free`, a short free text summary. Where a `verbatim` column returns paraphrases, Claude reinforces that it must be character-for-character. The schema is then adjusted, the sample re-run and the result confirmed.